# Reading the Results Sheet Before Sign-Off

A reviewer approving a preserved-thinking migration on the Claude API (Claude Fable 5.2, Claude Mythos 5.2, Claude Fable 5.1, Claude Mythos 5.1, Opus 5.5+, Sonnet 5.5+ or Claude Haiku 5.5) receives results from three arms. Arm 1 is the original harness. Arms 2 and 3 are the unfixed and fixed harness run with `drop_block`, the setting under which reasoning invalidated by a history edit is lost and the request still proceeds.

## What the sheet should contain

Expect one row per traffic class, with these columns side by side:

- scores for Arm 1, Arm 2 and Arm 3
- token usage
- the drop count from Arm 2 and the drop count from Arm 3

Send back a sheet that offers only an overall total.

## Deciding on the fix

| Arm 3 `prefix_binding_mismatch` entries | Arm 3 score against Arm 1 | Verdict |
|---|---|---|
| None on the slice | Within noise | Validated |
| None on the slice | Outside noise | Target not met |
| Some remain | Any | Target not met |

A `prefix_binding_mismatch` entry marks a block whose earlier conversation no longer matches. Entries from the model check, which decides whether the current model can read a block at all, are counted apart and do not spoil the zero. The zero is meaningful only when the slice replays thinking on most turns.

## Judging what the problem cost

Arm 2 answers a different question. Its `input_transformations` are logged for each response from the unchanged harness and matched with each conversation's score and token usage. That match tells the reviewer whether conversations that lost reasoning did worse or burned more tokens, and by how much.